`allowed_domains` on the `web_search` tool in Claude Managed Agents (beta) controls which sites results come from. It places no limit on what the query contains. The permission policy covers that gap: choose `always_ask` for `web_search` if the agent handles data you would not want sent in a search query, and `always_allow` if it does not. The companion tool `web_fetch` should use `auto`, because a URL the agent fetches can carry data to the site it points to.